The Claude for Government Web import copies your conversations, their attached files, and the projects you created into Claude Desktop. It can't import projects that other people shared with you. It also can't import anything from claude.ai or from other AI assistants. For the projects you created, it brings their instructions and the files you added, while files that other people added stay behind.